Two models start at `high` and three start at `medium` when Claude Sonnet 4.6 is set beside the current lineup on the Claude API. The `high` group is Claude Sonnet 4.6 and Claude Fable 5.2. The `medium` group is Claude Haiku 5.5, Claude Sonnet 5.6 and Claude Opus 5.6. These values are the per-model defaults of the effort parameter, the control that steers adaptive thinking.